**Nineteen tools for Dropbox content**

Nineteen tools are available when Claude is connected to a user's Dropbox files. Four have names starting with "create": `create_file`, `create_file_request`, `create_folder` and `create_shared_link`. Three start with "get": `get_file_metadata`, `get_file_request` and `get_shared_link_metadata`. Another three start with "list": `list_file_requests`, `list_folder` and `list_shared_links`. The remaining nine are `check_job_status`, `copy`, `delete`, `download_link`, `fetch`, `file_preview`, `move`, `search` and `who_am_i`. Together they form the full tool set shown in the Claude marketplace for the Dropbox connector for Claude.